**Who is responsible for a HIPAA-related Claude Code configuration**

Working out what an environment requires, and verifying that the deployed configuration satisfies those requirements, falls to the deploying organization. That is the warning attached to a pair of sample managed configuration files for Claude Code, which are recommended only as a place to begin. The files belong to the HIPAA settings example, described in `examples/settings/README-hipaa.md` in the anthropics/claude-code repository on GitHub.